An IT administrator asked developers by email to keep Claude Code's reasoning depth moderate, and few complied. To enforce it, he can deploy `maxEffortLevel`, the cap on a session's effort level, in managed settings:

```json
{
  "maxEffortLevel": "medium"
}
```

The key needs Claude Code v2.1.267 or later and is valid in any settings file, but managed settings are where it binds an organization. When several scopes set a cap, the lowest wins. A developer writing `"xhigh"` in user settings still gets `medium`, while one writing `"low"` gets `low`. If the organization has also set an effort limit for a particular model, the lower of those two caps applies. Because Claude Code applies the cap on the client, some requests can run above it.